For a PDF that should expire 24 hours after it reaches the Claude Files API, Java code adds one line to the upload builder and can log the result right away. The returned `FileMetadata` supplies both the ID and the expiry for printing. The added line is `.expiresInSeconds(86400L)`. Anthropic Java SDK 2.56.0 or later runs this without a beta header, and the expiry is not a guaranteed-deletion control.

```java
import com.anthropic.models.files.FileMetadata;
import com.anthropic.models.files.FileUploadParams;
import java.nio.file.Paths;

FileMetadata temporary = client.files().upload(
    FileUploadParams.builder()
        .file(Paths.get("/path/to/doc.pdf"))
        .expiresInSeconds(86400L)
        .build());
System.out.println(temporary.id() + " " + temporary.expiresAt()); // an Optional
```